**Two optional `helm install` flags for the reinstall**

`--server-side=false` and `--force-conflicts` each apply to one case when you reinstall the self-hosted Claude Managed Agents sandbox chart. Use `--server-side=false` if you run Helm 4 and your first install came from the release archive's Kustomize overlay:

```bash
helm install cma kubernetes/chart --namespace cma -f cma-values.yaml --wait --server-side=false
```

Use `--force-conflicts` on a retry when `.spec.replicas` is the only conflict. After any failed install, fix the cause and repeat the whole reinstall step. Don't run `helm uninstall`, because it deletes the sandboxes' network policies.